**What is `is_coordinated`?**

*There's a boolean called `is_coordinated` on the projects I pull from the Compliance API. Does it relate to sharing or something?*

It tells you which kind of project you're looking at. Claude Enterprise organizations can have classic projects, which bundle chats, and projects in the new projects experience, where Claude coordinates related work in one ongoing conversation. The project endpoints return both kinds in one list with the same fields, so this flag is how you separate them: `true` is the new projects experience and `false` is classic. In Python:

```python
classic = [p for p in projects if not p["is_coordinated"]]
coordinated = [p for p in projects if p["is_coordinated"]]
```